**Surviving a restart while serving custom tool calls**

A restart of the host process ends any loop that reads events from `client.beta.sessions.events.stream` in the Python SDK and services the custom tool calls of a Claude Managed Agents session. Custom tools are the ones whose results the developer's application supplies, so the session waits on that process. For development the streaming loop is a good fit. A production deployment, such as a fraud-review agent that pauses for human verdicts, should be triggered by a webhook instead, registered for `session.status_idled`.